**Real events from Zoom Team Chat are reaching my server, but each one is rejected with "Invalid signature". What should I check?**

Check your secret token. The Team Chat webhook guide in the Zoom plugin (anthropics/knowledge-work-plugins) attributes the "Invalid signature" error to a wrong secret token, and its fix is to verify that `ZOOM_VERIFICATION_TOKEN` matches the value in Zoom Marketplace.

That token is the secret your server uses to calculate the expected signature for an incoming webhook, while Zoom's signature arrives in the `x-zm-signature` header. The guide reads the token from an environment variable instead of hardcoding it:

```javascript
const SECRET_TOKEN = process.env.ZOOM_VERIFICATION_TOKEN;
```

Compare the value your server has in that variable with the one in Zoom Marketplace. A hand-made curl request is a separate case, since the guide expects it to fail signature verification.